`/pre-meeting`, the client review preparation skill in Anthropic's Claude for Financial Advisors plugin, instructs that Claude never appear in the first person in the prep document it writes. Claude does not show up as "I", "me" or "my" anywhere in the file, talking points included. The document is written in the advisor's voice or in no voice at all. The closing chat message is separate from the document and is not covered by the rule.